**Error: "spend limit increase request is already approved"**

"spend limit increase request is already approved" is the 400 message that the Claude Enterprise Admin API returns when the deny endpoint, `POST /v1/organizations/spend_limit_increase_requests/{spend_limit_increase_request_id}/deny`, is called on a request that was approved earlier. Denying a request that is already denied behaves differently and returns 200. The contrast between the two results lets automation distinguish a retry from a conflicting decision. Enterprise organizations with usage credits enabled can use this API, which is in public beta.